Setup notes inherited by a new hire at an airline-catering firm say to tick a settings permission when making a key for the configuration viewer. The key-creation form offers no such option, and she wonders whether her account lacks some right.

The notes are out of date. On Claude's Compliance API, `read:compliance_org_settings` is a retired scope: it authorizes no request, and it cannot be selected or granted when a key is created. The endpoint her viewer calls,

```text
GET /v1/compliance/organizations/{organization_id}/settings
```

requires `read:compliance_org_data`, the same scope as the other organization endpoints. Its 403 message also lists `read:org_audit`, the read-only audit scope, as accepted. She should create a Compliance Access Key (`sk-ant-api01-...`) with `read:compliance_org_data` selected. A Console Admin API key made on the Admin keys page cannot hold that scope.